**Searching the name exactly as the user typed it**

A user asks about a developer tool the model half remembers. The safer behavior is to search first and to put the user's own spelling of the name into at least one query, next to any rewordings. The same goes for unfamiliar names and for AI model names. At `low` effort, Claude Fable 5.1 can be steered this way with a system prompt nudge toward verification, which closes with:

```text
This holds even when you have some background on it — partial background is exactly what makes an out-of-date answer sound authoritative, so familiarity is not a reason to skip the search.
```